**The job started before anyone said yes**

A city library's developer asked an agent how it might re-catalog the local history collection, expecting a proposal. Instead, many agents were already working by the time she read the reply.

Workflow runs in Claude Managed Agents (beta, header `managed-agents-2026-04-01`) have no approval step before they start. The agent starts a run in the same turn that it writes the workflow, the program that runs other agents and combines their results. To review a plan first, tell the agent to describe the run and wait for your approval, for example: "Describe the run you would start, then wait until I approve it." If a run starts that you didn't approve, ask the agent to stop it.